Everything on Ingrid's checklist is done: controller, gVisor nodes, labelled namespace, Secrets. Yet her sandbox install on a research lab's cluster is refused, and the one part of the values file she skipped was the outbound network settings.

The cma-sandboxes Helm chart, from the Kubernetes recipe in the anthropics/anthropic-cli repository, refuses to install while `egress.clusterCIDRs` is empty, unless `egress.clusterIsPrivate` is true. The check exists so that the API endpoint is never left reachable by omission.

Ingrid has two ways forward. She can fill in `egress.clusterCIDRs` (a CIDR is an IP address range), in the form the chart's `values.yaml` documents. Or, if her cluster really is private, she can declare that and leave the ranges empty:

```yaml
egress:
  clusterIsPrivate: true
```

With neither value set, the install stays blocked.